Look at the URL a credential is sent to before trying to identify its owner in a Claude Managed Agents (beta) `limited` sandbox audit. If the URL contains `/v1/claude_code/routines/`, you hold a Claude Code routine token, and testing it is off limits since a valid request would start a run. Its owner is the routine's claude.ai organization; the routine's owner can give you the ID, or you can switch to that organization and open claude.ai > Settings > Account. For any other key, a Claude API call from outside the sandbox returns the owner's ID in the `anthropic-organization-id` response header.